**When I ask Claude to do something in a Slack channel, is it acting as me?**

*I assumed it borrows my logins, so the logs in our tools would show my name.*

For a channel's shared work, it doesn't. Claude Tag acts by default with its own service accounts: the Claude app in Slack, the Claude GitHub App on code, and in every other tool the service account your organization provisioned. The requester's own access isn't used for that shared work.

Two consequences follow. Every action taken through the channel's connections is attributable to Claude Tag, which makes audit clean. And least privilege is decided when each tool is connected. A member's own connectors are a separate matter: with that member's approval they can serve the member's own task.